**My agent host restarted. I assume that if MCP Events can't replay what I missed, it just carries on silently like the old notifications did?**

It tells you instead. After a restart or a disconnect, a client of MCP Events (the Model Context Protocol extension, in Beta) resubscribes using the cursor it stored, which marks its position in the event stream. When the server is unable to serve from that position, its response says so:

```
truncated: true
```

That flag lets the client know that events were skipped. The older MCP notifications have no cursor at all, which is why their gaps go unnoticed. One exception applies: for an event type with no addressable history the server returns `cursor: null`, so the client always starts from now and can't recover events from the gap.